**Covered Models in the advisor role**

Covered Models, of which Claude Opus 5.6 is one, require 30-day data retention unless an organization qualifies to use them with zero data retention. The rule follows the model into the advisor role of Claude Platform's advisor tool (beta), where an executor model consults it mid-generation. An organization or workspace that doesn't meet the requirement sees the request fail. This restriction narrows the tool's zero data retention eligibility. Claude Opus 5.5 is not a Covered Model and can advise the same executors.